The OAuth 2.0 `client_credentials` grant is the mechanism Okta uses to issue OIDC access tokens to an Okta service application, which makes Okta usable as a provider for Workload Identity Federation (WIF) with the Claude API. The workload first authenticates to Okta, typically with `private_key_jwt`, which means it stores no shared secret. Okta returns a signed JSON Web Token (JWT). The workload then presents that JWT to Anthropic and receives a short-lived access token in exchange.